**New to preserved thinking here. If I add a system prompt only on turn three of a Claude chat, what should I expect to see?**

It depends on `thinking.block_binding.prefix_mismatch_behavior`, sent with the beta header `thinking-binding-controls-2026-08-01`. Take a three-turn session on `claude-opus-5-6` with adaptive thinking. The new system prompt changes what precedes the thinking blocks from turns one and two.

Under `"drop_block"`, the first two responses have no `input_transformations` entries, and the third lists the earlier blocks. Printing type, path and reason gives:

```text
thinking_dropped messages.1.content.0 prefix_binding_mismatch
thinking_dropped messages.3.content.0 prefix_binding_mismatch
```

You may see fewer lines, since Claude Opus 5.6 can skip thinking on a turn. Under `"error"`, the third request fails with the 400 error saying that the block is bound to a different conversation.